Whether a failed request in a Claude API Message Batch can be sent again unchanged depends on the kind of failure. A server error can safely be retried, whereas a validation error needs a corrected request first. Python code tells them apart by testing for the type `"invalid_request_error"` on the error object, found two `error` levels down at `result.result.error.error`. The example uses an `anthropic.Anthropic()` client and an existing `message_batch`.

```python
for result in client.messages.batches.results(message_batch.id):
    if result.result.type == "errored":
        needs_fix = result.result.error.error.type == "invalid_request_error"
        print(result.custom_id, "fix first" if needs_fix else "safe to retry")
```